A successful return from `startCloudRecording()` does not yet mark a session as recording in the partner-built Zoom plugin's Windows Video SDK example, kept in Anthropic's `knowledge-work-plugins` repository. The `RecordingManager` class waits for the `RecordingStatus_Start` notification before changing its state to true. Three events clear that state: `RecordingStatus_Stop`, `RecordingStatus_DiskFull`, and a `stopCloudRecording()` call that succeeds:

```cpp
ZoomVideoSDKErrors err = m_recordingHelper->stopCloudRecording();
if (err == ZoomVideoSDKErrors_Success) {
    std::cout << "Cloud recording stopped" << std::endl;
    m_isRecording = false;
    return true;
}
```

The flag that holds this state is `m_isRecording`.